Stored transcripts let one agent improve another. A second agent reads many of them, identifies common failure modes, converts the most important into evals, and then hillclimbs (iterates toward the evals' targets) by changing the first agent or its architecture. Telling real improvement from overfitting requires a holdout set of evals that this process never uses. Anthropic calls the pattern a self-improving loop and says, in the December 14, 2026 article "Don't let infrastructure slow down your agent build," that many of the agents it deploys use one.